The review-gate table in the `build-guide` skill (legal-clinic plugin, anthropics/claude-for-legal) lets a supervising attorney configure how routine student work is checked. For an intake summary there are three options: the student writes it and the supervisor reviews at case rounds, the supervisor reviews before the client sees it, or the student keeps it. An internal memo is either reviewed by the supervisor or kept by the student. Routine client letters (appointment, document request, brief status) are either reviewed by the supervisor or sent directly by the student. The student works directly from the research-start roadmap.